**Free API credits for safety and alignment research**

An alignment researcher who wants to run experiments on Claude models without paying for the API usage may qualify for free credits from Anthropic. Eligibility depends on the subject: the work must address an AI safety or alignment topic that Anthropic regards as high priority. Anthropic offers these credits so that getting started on such research is easier, and they apply to its standard model suite. The channel for obtaining them is called the External Researcher Access Program.